`effort` records the effort level applied to a request on two Claude Code OpenTelemetry events, `claude_code.api_error` (an API request to Claude failed) and `claude_code.api_refusal` (the request returned `stop_reason: "refusal"`). The attribute isn't always present. Claude Code omits it whenever it sends no effort level with the request, for example on a model that doesn't support effort.